Sending an invoice, an estimate or a payment link from Claude is still possible through a QuickBooks connector that is being retired, and so is getting reports, bills, customers, payroll and loan details. These abilities last only until the retirement; the connector stops working in January 2027. In the Claude marketplace its listing is titled "[Retiring] Intuit QuickBooks".